**Q: A colleague told me our org has a "library" marketplace for uploaded Plugins, but I don't see it when I list marketplaces. Is the listing broken?**

Probably not. In a Claude Enterprise organization, the library marketplace is the organization-owned marketplace with source `manual` that receives uploads when no marketplace is named. It doesn't exist in advance: it is created the first time something is put in it. Until that first item arrives, `GET /v1/organizations/plugin_marketplaces` in the Claude API's beta Plugins API has nothing to show for it, and from that point on it appears in the list. To look for it, narrow the listing to organization-owned, uploaded marketplaces:

```bash
curl "https://api.anthropic.com/v1/organizations/plugin_marketplaces?owner_type=organization&source=manual" \
    -H 'anthropic-version: 2026-10-21' \
    -H "Authorization: Bearer $ANTHROPIC_API_KEY"
```